**Q: Private plugin marketplace over SSH in Claude Code. Requirements? Custom ssh wrapper honored?**

There are two requirements, since Claude Code never prompts while cloning a private marketplace. The git host has to be listed in your `known_hosts` file already, and your key has to work without asking for a passphrase.

Your wrapper is honored. If your git setup points to an SSH program through `GIT_SSH_COMMAND`, `GIT_SSH`, or `core.sshCommand` in your git config, Claude Code runs that program.

For an SSH source, pass the `git@host:path` form to `/plugin marketplace add` in a session or to `claude plugin marketplace add` in your shell.